**Q: For a simple lookup with the Data Analyst plugin's `/analyze`, I should get the query along with the number, correct?**

Correct. For quick answers, which is the skill's term for a single metric, simple filter or factual lookup, the `/analyze` skill in Anthropic's Data Analyst plugin tells Claude to do two things. It should state the answer directly with relevant context, and it should include the query it used. The query can be shown collapsed or in a code block, and the stated reason for including it is reproducibility. A request at this level looks like this:

```
/analyze How many new users signed up in December?
```